Where do the toolset classes for Claude Managed Agents come from in a PHP project? The API client is imported as `Anthropic\Client`, but the objects that describe an agent's toolset and its permission policy live in a different place. With the Anthropic PHP SDK (1.0.0 or later), classes such as `BetaManagedAgentsAgentToolset20260401Params` and `BetaManagedAgentsAutoPolicy` are imported from `Anthropic\Beta\Agents`.

```php
use Anthropic\Client;
use Anthropic\Beta\Agents\BetaManagedAgentsAgentToolset20260401Params;
use Anthropic\Beta\Agents\BetaManagedAgentsAutoPolicy;
```